**`data_residency.allowed_inference_geos`**

`allowed_inference_geos` is a field of the `data_residency` object in the Claude API's beta Create Workspace endpoint (`POST /v1/organizations/workspaces`). It sets which inference geo values the Workspace permits. The field has two forms. The string `"unrestricted"` allows all geos and is the default when the field is omitted. The alternative is an array of specific geos, whose possible members are `"global"` and `"us"`.

```json
{
  "name": "Research",
  "data_residency": {
    "allowed_inference_geos": ["global", "us"]
  }
}
```